**Q: Before I wire Claude for Foundation Models into my app, I'd love to run something that already works end to end. Is there a sample project?**

There is one in the package's repository, github.com/anthropics/ClaudeForFoundationModels, under `Examples/ClaudeExample`. It is a runnable command-line target that streams a chat turn to the terminal, so you get a complete working program for this beta Swift package, which brings Claude to Apple's Foundation Models framework. Adding the `--search` flag enables server-side web search for that turn. Running the example requires a macOS 27 host, and macOS 27 is in beta.